To build a plain agent on the Claude API in Python, send the conversation, keep everything the model returns, run the tools it asks for, return the results, and go around again until an answer is recorded. Keeping everything means appending all of `m.content`, not only the text, so thinking blocks stay in `history`. Tool requests are the blocks whose type is `"tool_use"`.

```python
while True:
    m = client.messages.create(
        **cfg.kwargs(), max_tokens=MAX_TOKENS, system=prompt, tools=tools, messages=history
    )
    history.append({"role": "assistant", "content": m.content})  # thinking blocks included
    uses = [b for b in m.content if b.type == "tool_use"]
    ...  # stop once an answer is recorded; otherwise run the tools and send results
```

Here `cfg` holds the model, effort, and thinking. The Claude Cookbook's latency guide names this loop `baseline_task()`.